**Q: Which Claude API setting actually makes the model spend fewer tokens? I keep going back and forth between effort and the output cap.**

Effort. The effort parameter governs how much thinking, tool calling, and self-verification the model does. The model can see it, and a lower level usually generates fewer tokens.

The output cap, `max_tokens`, is invisible to the model. Since the model has no idea where the cap sits, lowering it does not produce more economical writing. What happens instead is that any turn needing more room gets discarded, and you are billed for it anyway. Leave `max_tokens` roomy and save money through effort, checking quality on your own traffic, because how much accuracy lower effort gives up depends on the task and the model.